**Paired tools in the PagerDuty connector for Claude**

The PagerDuty connector for Claude provides a browse tool and a matching manage tool for each of seven areas. Its Claude marketplace listing names the pairs as follows:

- `browse_incidents` and `manage_incidents`
- `browse_services` and `manage_services`
- `browse_schedules` and `manage_schedules`
- `browse_teams` and `manage_teams`
- `browse_event_orchestrations` and `manage_event_orchestrations`
- `browse_alert_grouping` and `manage_alert_grouping`
- `browse_status_pages` and `manage_status_pages`

Within a pair, the two names differ only in the prefix, `browse_` or `manage_`.